The AI Factory is the flagship offering of JAKALA, a Milan-based data and AI company. It is an integrated delivery model that brings three things into one governed engagement: proprietary data infrastructure, in-house AI products, and production agents. According to Anthropic's case study on JAKALA, Claude serves as the reasoning engine, running across 3,000+ employee seats and inside the production agents that JAKALA deploys in its clients' environments.